**The `Authorization` header for Message Batches on Google Cloud (Anthropic managed)**

The `Authorization` header in a Create a Message Batch request on Google Cloud (Anthropic managed) carries a Google access token as a bearer token. In curl, the token is produced inline by the command `gcloud auth application-default print-access-token`. Two more headers accompany it, one for the JSON content type and one for the API version:

```bash
-H 'Content-Type: application/json' \
-H 'anthropic-version: 2026-10-21' \
-H "Authorization: Bearer $(gcloud auth application-default print-access-token)"
```

The Claude API example puts `$ANTHROPIC_API_KEY` after `Bearer` in this header instead.